The default request timeout in the Anthropic Python SDK is 10 minutes. It governs Claude API requests from a client that was built without a `timeout` value, such as a plain `anthropic.Anthropic()`. When the limit is reached, the SDK raises `anthropic.APITimeoutError`. Timed-out requests are also retried, and the number of retries follows `max_retries`, the client's retry count setting.